`versions.md` in Anthropic's mcp-server-dev plugin has a "How to verify" part with commands for re-checking its version pins. Two of them cover the `@modelcontextprotocol/ext-apps` package and the Cloudflare template:

```bash
# ext-apps latest
npm view @modelcontextprotocol/ext-apps version

# CF template still exists
gh api repos/cloudflare/ai/contents/demos/remote-mcp-authless/src/index.ts --jq '.sha'
```

The `npm view` command shows the latest ext-apps version. The `gh api` command confirms that the `remote-mcp-authless` template in the `cloudflare/ai` repository still exists.